**Two ways to give a Claude Bedrock client its AWS identity**

Credentials for Claude on Amazon Bedrock can come from outside the program or from inside it. Outside, the default AWS credential providers find them in places like `~/.aws/credentials` or the variables `AWS_ACCESS_KEY_ID` and `AWS_SECRET_ACCESS_KEY`. Inside, the access key and secret key go to the constructor, joined by a session token when the credentials are temporary. In TypeScript the `AnthropicBedrock` options look like this:

```typescript
import AnthropicBedrock from "@anthropic-ai/bedrock-sdk";

const client = new AnthropicBedrock({
  awsAccessKey: "<access key>",
  awsSecretKey: "<secret key>",
  awsSessionToken: "<session_token>",
  awsRegion: "us-west-2"
});
```

Python's `AnthropicBedrock` names the three credential arguments `aws_access_key`, `aws_secret_key` and `aws_session_token`.